**`SELF_HOSTED_AGENT_PROXY_HOOKS_DIR`**

`SELF_HOSTED_AGENT_PROXY_HOOKS_DIR` is the environment variable that tells Claude Code's self-hosted Agent Proxy which folder holds the request hook, an executable named `request` that can block or answer requests. Without the variable, the proxy runs no hook. The lookup happens a single time, when the proxy starts. If the folder or the `request` file doesn't exist at that moment, the proxy still starts, runs without a hook, and logs `agent_proxy_hook_missing`.